# Code review: a Python sweep loop for Claude API configurations

The submitted script compares Claude API configurations on cost. Every function in it is the project's own helper.

```python
for config in configs:
    requests = sample_from_logs(25)
    responses = run_in_parallel(config, requests)
    report(config, responses, compare_to=baseline)
```

**Sampling inside the loop.** Each configuration receives different requests. A minimal eval needs frozen inputs, drawn once from production logs or written by hand and reused unchanged. Its other two parts are a judgment per output and a runner that executes one configuration per invocation and reports pass rate with cost per task. The sweep is then a loop over that runner.

**Parallel sends.** One configuration adds prompt caching, and it needs a warm cache. Measured cold, its 1.25x cache writes dominate and the change appears to raise cost. Send sequentially and measure from the second request.

**Fixed `baseline`.** The original baseline is the reference for the first lever only. Later levers are compared with the last configuration kept, and each should arrive as a separate diff so that its effect is attributable and reverting is clean.

**No judgment.** If grading is truly unavailable, an effort sweep may still run cost-only: the same matrix, no pass-rate column, and each task's outputs at every effort setting side by side for human review.

**No estimate.** Compute inputs × configs × baseline cost per task and get approval before running. Allow for repeated trials and for a model-graded judge if one is used. A later shadow-run on live traffic roughly doubles production spend while active and is approved separately.

A corrected runner for one configuration:

```python
def run_config(config, frozen_inputs):
    rows = []
    for request in frozen_inputs:  # sequential
        response = call_claude(config, request)
        rows.append((response, response.usage, judge(request, response)))
    return rows  # for a caching change, measure cost from rows[1:]
```